**Does refusal fallback work the same on Claude Haiku 5.5?**

I'm moving a streaming feature to Claude Haiku 5.5 (`claude-haiku-5-5`). My plan was to let the API retry refused requests on a second model. That's available on every model, right?

**Answer:** Not on this one. Fallback means continuing on another model after a safety classifier refuses a response, and it comes in two forms. Server-side fallback, which retries inside the API, isn't available on Claude Haiku 5.5. Client-side fallback, which retries in the SDK, handles only some refusals in a stream on that model. Keep your own handling for the rest: when a Messages API stream ends with `stop_reason` `"refusal"`, replace the partial text with a message and remove the declined turn from the history.